**Emulated tool calls in early MCP sampling**

Complex prompting plus custom output parsing was once how a Model Context Protocol (MCP) server could imitate tool calling when it made `sampling/createMessage` requests. A server that didn't go to that trouble was limited to simpler requests with no agentic behavior, because sampling offered no explicit tool-calling support. Closing that gap, as it existed on 2025-09-30, motivated the proposal created on that date: SEP-1577, "Sampling With Tools", now Final and kept as a historical record.